**My parser reads `config` from every environment event and crashes on archived ones. Is the data malformed?**

The data is fine; the `environment_archived` activity simply has no `config` field. In the Compliance API feed (`GET /v1/compliance/activities`), an archive record gives you `environment_id`, `actor` and the common optional fields such as `id` and `created_at`, with no configuration summary.

Creation and deletion records do include `config`, and it describes a different moment in each. On `environment_created`, it summarizes the configuration the environment was created with. On `environment_deleted`, it summarizes the configuration the environment had when it was deleted. Have the parser check `type` first and skip the `config` lookup when the value is `environment_archived`.